Suppose turn one of a Claude API conversation sent only the `cache-diagnosis-2026-04-07` beta header, and turn two referred back to it through `previous_message_id`. After the cache diagnostics change of September 9, 2026, turn one succeeded without having its fingerprint stored, because storage required the `diagnostics` object in the request. To avoid this, put that object on all turns, setting `"previous_message_id": null` on the opening one. Without it, the result that turn two reported was `previous_message_not_found`.